The `config-guide` skill in claude-tag-troubleshoot, Anthropic's Claude Code plugin for setting up and debugging @Claude, prefers workspace agent scopes over per-channel agent scopes for shared configuration. Its example is ten channels that need the same setup, for which one workspace agent scope should be configured. Channel agent scopes, in the skill's advice, should be created only for genuine per-channel differences, such as a different default repo or a channel-specific instruction.